**Is Claude fallback credit available on cloud platforms?**

*We call Claude through Amazon Bedrock. I assumed the refusal credit token only exists on Anthropic's own API. Right?*

No, Bedrock has it too. Fallback credit, where a refusal carries a token that a retry on a fallback model redeems, is in beta on all of these:

* Claude API
* Amazon Bedrock, including bedrock-runtime
* Claude Platform on AWS
* Claude Models on Google Cloud (Anthropic managed)
* Claude Models on Google Cloud (Google managed)
* Microsoft Foundry

One detail applies to your setup. Amazon Bedrock and Claude Models on Google Cloud (Google managed) have no workspaces, so on those two platforms the token is bound to your caller identity.